Watching for error codes will not reveal every restriction of Azure-hosted Claude deployments in Microsoft Foundry. One substitution is silent: an image coming from an MCP tool is swapped for text, with no error returned. An application that relies on those images should account for this when using Hosted on Azure. Among Anthropic's tools, one recognizes an Azure-hosted deployment and adjusts its features without manual setup, and that tool is Claude Code.